An application built on the Claude Agent SDK for TypeScript may want to know that a transient API error occurred and is being retried, which attempt is under way, how many retries are allowed at most, how long the delay is, and what the error status was. Version 0.2.77 made those details visible in a system message named `api_retry`.